Two customers of an event-ticketing vendor want the same support assistant, one on Microsoft Foundry and the other on Claude Platform on AWS. The assistant asks the model for more work when a refund case gets complicated partway through a chat. It does this with per-message `effort`, set through `output_config` on a system message under beta `mid-conversation-output-config-2026-07-01`.

Each platform adds a limit. Claude Platform on AWS doesn't offer the feature for the Claude Mythos models. Microsoft Foundry covers every supporting model: Claude Fable 5.2, Mythos 5.2, Fable 5.1, Mythos 5.1, Opus 5, Opus 5.6, Sonnet 5.6, Opus 5.5, Sonnet 5.5 and Haiku 5.5, the last two with thinking on only. On Foundry, though, Claude Opus 5.6 and the Fable and Mythos models have it only on Hosted on Anthropic deployments.

A model such as Claude Opus 5.5 avoids both limits.